**Design note: citing Claude model documents in a team wiki**

Our wiki cites Anthropic's detailed model documentation whenever it names a Claude model. The citation record keeps three fields separate: the document title, the address, and the list of models covered. Several cases explain why.

The title cannot be assumed. Claude 3 and Claude 2 use "Model Card" where the other documents use "System Card". We cite them as the Claude 3 Model Card (https://www.anthropic.com/claude-3-model-card), noting that the 3.5 addendum is part of it, and the Claude 2 Model Card (https://www.anthropic.com/claude-2-model-card).

The address cannot be derived from the title. The Claude Sonnet 3.7 System Card, which gives performance and safety details for that model, lives at https://www.anthropic.com/claude-3-7-sonnet-system-card, where "3-7" precedes "sonnet". The joint card for Claude Haiku 3.5 and Claude Sonnet 3.5 is a PDF file served from www-cdn.anthropic.com.

The models field must accept several values. Claude Fable and Claude Mythos are paired by version, giving three two-model records:

- Fable 5 and Mythos 5: https://www.anthropic.com/claude-fable-5-mythos-5-system-card
- Fable 5.1 and Mythos 5.1: https://www.anthropic.com/claude-fable-5-1-mythos-5-1-system-card
- Fable 5.2 and Mythos 5.2: https://www.anthropic.com/document/claude-fable-5-2-mythos-5-2-system-card

Claude Mythos Preview stays outside those pairs. Its record lists one model and points to https://www.anthropic.com/claude-mythos-preview-system-card.